A freelance developer joins a botanical garden's team for a month to finish its plant-label writer. The team lead needs to let her in and considers picking out individual abilities one at a time, from a list he hasn't finished compiling.

Claude Models on Google Cloud (Anthropic managed) already bundles its IAM permissions into three predefined roles:

```
roles/claude.viewer
roles/claude.user
roles/claude.admin
```

The lead chooses one and grants it on the Google Cloud project. Where the grant is made differs from where the check happens: the role is granted on the project, and the permissions inside it are checked on a workspace or on the Anthropic organization when a request arrives.

Because the freelancer must send messages to generate labels, she needs `messages.create`. Claude Viewer lacks it, and Claude User is the smallest of the three roles that has it, so the lead grants `roles/claude.user`.